A redeemed fallback credit appears as a transfer between two fields of the retry response's `usage` object. `cache_creation_input_tokens` goes down, and `cache_read_input_tokens` goes up by an equal amount. Fallback credit is the Claude Platform beta for retrying a refused request on another model without paying for caching twice. The transfer is a billing change only. The fallback model's cache is still written, and the next turn on that model can read from it.